**Q: Our people love the "Send to …" button on artifacts. Which audit event covers a file being exported to one of those outside apps, and what counts as a "partner" anyway?**

The event is `claude_artifact_sent_to_partner` (object `ClaudeArtifactSentToPartner`) in the Compliance API feed at `GET /v1/compliance/activities`. It records that a member sent an export of an artifact to a partner application with "Send to …". Concretely, a file exported from the artifact was made available over a temporary link for the chosen partner to fetch. A partner is a third-party application listed in Claude's connector directory.

A similarly named activity, `claude_artifact_partner_send_requested`, covers a different event: a member asking Claude to make a copy in a partner application.